Claude Sonnet 5.6 costs $2 for input and $10 for output per million tokens (MTok), half of the $4 and $20 that Claude Opus 5.6 charges. Its comparative latency is rated Fast, against Moderate for Opus 5.6. The two models are alike on several other specifications: a 1M-token context window, 128K max output on the synchronous Messages API, adaptive thinking that is always on, `medium` default effort on the Claude API, and a reliable knowledge cutoff of October 2026.